For Claude to work directly with Google Drive, Microsoft 365 or CoCounsel Legal (Thomson Reuters) while analyzing a regulation in Claude Cowork, each of those tools has to be connected on its own. The person setting this up decides which tools Claude uses and controls the permissions and access. The link added per tool is called a connector.